**I figured the Python SDK would cap silly values like a huge key repeat or a five-minute wait. Should I just clamp them in my desktop driver?**

There is no cap, and clamping is the wrong fix. The beta computer toolset in Anthropic's Python and TypeScript SDKs puts no limit on a `duration`, a `repeat` count, or a `scroll_amount`. Your driver, the code that operates the desktop, decides what it will honor. Turn down a point outside the screenshot, a `wait` lasting several minutes, or a very large `repeat` or `scroll_amount` by raising `ToolError` (throw it in TypeScript). Don't nudge the value into range. A clamped coordinate, for example, would click somewhere Claude never chose, while an error message lets Claude send a corrected call.